PDF, DOCX, or EML: these are the formats in which a finished legal document is returned to the user, in the same Claude conversation where the questions were answered. The answers reach the assembly engine directly, and that engine produces the file. This is the delivery step of the Smarter Drafter MCP, as set out in the Claude marketplace listing for Smarter Drafter.